**`claude-plugins-official` and `marketplace.anthropic.com` are not sources**

`claude-plugins-official` is the name of Claude Code's official plugin marketplace, a catalog of plugins, but the bare name is not a valid source for adding it. The bare hostname `marketplace.anthropic.com` is invalid too. In a session, add the official marketplace with the GitHub shorthand:

```text
/plugin marketplace add anthropics/claude-plugins-official
```

The clone URL also works:

```text
/plugin marketplace add https://github.com/anthropics/claude-plugins-official.git
```